**Firewall locked down, `127.0.0.1` still reachable**

A page loaded through the browser toolset (beta in the Anthropic Python and TypeScript SDKs) can contact services on loopback even though external network rules look strict. The reason is placement. A Kubernetes NetworkPolicy and a cloud firewall are both enforced outside the browser's container, and loopback traffic within the container is beyond their view. With no other protection, every loopback listener is open to the page. One notable listener is the DevTools port, which reveals which tabs are open and the control address for each of them.